Sales leaders reviewing renewal risk are better served by a single link than by last Tuesday's spreadsheet, which captures only one moment. Claude Cowork can turn the table of scored renewal accounts into that link and let viewers filter it by segment, by owner, or by risk. The way to get it is to ask Cowork to publish the renewal-risk table as an artifact.